**My manager has to approve our Safety Case reply and wants to know what the company is asserting and what we must disclose. Summary?**

In Enterprise Frontier Safeguards (beta), the reply is called a Safety Case Response, and it states whether you found a violation: `violation` or `no_violation`. Sending it confirms that your team investigated, identified the cause and, if a violation occurred, took steps to ensure that it doesn't happen again.

Disclosure is optional. Anthropic doesn't need names, evidence, or Transcripts from you. Your manager should know, though, that any information you choose to include becomes part of the Safety Case, and that the response closes the case, so it can't be changed or added to later.